**Our runbook says to open "Connect tokens" on the tunnel's page in claude.ai. One of our older MCP tunnels has no such area. Am I missing a permission?**

The cause is the tunnel's origin. In Claude Enterprise, an MCP tunnel whose page lacks **Connect tokens** comes from the research preview. Other signs of a research preview tunnel are a **Beta** badge or a **Beta token** on its page.

The fix is to follow the procedure called "Upgrading from research preview". Keep the release in mind while you troubleshoot: for a research preview tunnel, the current troubleshooting instructions apply only on release 3.0.0 or later. On an earlier release, do the upgrade or contact your Anthropic account team.